**Using an organization-wide key with an MCP tunnel**

Holding a Developer API key scoped to the whole organization is enough to call a tunneled Model Context Protocol server from the Messages API, provided you set the `anthropic-workspace-id` header to the workspace that created the tunnel. MCP tunnels on Claude Platform (research preview) require requests to run in that workspace. A Developer API key scoped to it, or a CLI sign-in token for it, also qualifies. So does a Workload Identity Federation token for that workspace carrying `workspace:developer` or `workspace:inference`. One scope that gives no Messages API access is `workspace:manage_tunnels`.